**Briefing: export, inference and scripted access in the Ultralytics YOLO plugin**

*Subject.* The Claude marketplace lists a plugin named Ultralytics YOLO (claude.com/marketplace/plugins/ultralytics-yolo), a set of agent skills for Ultralytics YOLO and Ultralytics Platform. Its stated range runs from model selection, dataset annotation, training and tuning to inference, export and deployment. The interfaces it covers are the Platform web UI, the Python package, and the `yolo` and `ul` CLIs (command-line interfaces). This briefing looks at three of the skills.

*Exporting a model.* The yolo-export skill is for exporting or deploying Ultralytics YOLO models, in Platform or in code. Platform users work in the Export tab, while code users have `yolo export` and `model.export()`. The formats it names include ONNX, TensorRT, CoreML, Core AI, OpenVINO, LiteRT and NCNN.

*Running a model.* Inference, the act of applying a model to input, is handled by yolo-inference. The skill applies to testing, running or deploying YOLO inference on images, video, webcams or streams. On the Platform side it covers Platform Predict and dedicated endpoints, and on the code side `model.predict()` and `yolo predict`. Both yolo-export and yolo-inference mention deploying, the first for models and the second for inference.

*Operating the Platform from code or a terminal.* When Ultralytics Platform is driven from a terminal, a script or app code, the relevant skill is platform-cli. It covers the Python SDK, found on PyPI as `ultralytics-platform`, and the ul cloud CLI, in which a command takes a resource, an operation and key-value arguments:

```
ul cloud RESOURCE OPERATION key=value
```